# Code review: two Messages API requests moved to Claude Haiku 5.5

The pull request changed only the model ID, from `claude-haiku-4-5` to `claude-haiku-5-5`. Both JSON bodies below need more work.

**Request A**

```json
{
  "model": "claude-haiku-5-5",
  "max_tokens": 16000,
  "thinking": { "type": "enabled", "budget_tokens": 8000 },
  "messages": [{ "role": "user", "content": "..." }]
}
```

Blocking: a fixed thinking budget was valid on Claude Haiku 4.5, but Claude Haiku 5.5 answers `{"type": "enabled", "budget_tokens": N}` with a 400 error. Switch to adaptive thinking, where `output_config.effort` sets how much the model thinks:

```json
{
  "model": "claude-haiku-5-5",
  "max_tokens": 16000,
  "thinking": { "type": "adaptive" },
  "output_config": { "effort": "medium" },
  "messages": [{ "role": "user", "content": "..." }]
}
```

If the old budget was deliberately small to save tokens, pick a lower effort level. Claude Haiku 5.5 then thinks less and can skip thinking altogether on simpler requests.

**Request B**

```json
{
  "model": "claude-haiku-5-5",
  "max_tokens": 16000,
  "temperature": 0.2,
  "thinking": { "type": "disabled" },
  "messages": [
    { "role": "user", "content": "Summarize this ticket: ..." },
    { "role": "assistant", "content": "Summary:" }
  ]
}
```

Blocking: the last message is an assistant prefill, meaning a final assistant turn that the model is expected to continue. Claude Haiku 4.5 takes one when thinking is off. Claude Haiku 5.5 returns a 400 error for it, and disabling thinking does not help. Delete that turn so that `messages` ends with the user.

Also remove `temperature`. Requests to Claude Haiku 5.5 should leave out all three sampling parameters, `temperature`, `top_p`, and `top_k`. Describe the wanted behavior in the prompt, for example by asking for short, factual summaries.